Leila Salazar writes setup scripts for new hires, and one plugin bundles a server that sits idle until someone opens a menu and fills in its settings by hand. She wants the script to finish the job. Claude Code 2.1.285 gave her two commands. For a bundled `.mcpb` MCP server, `claude plugin install --config` accepts `<server>.<key>=<value>`, so the server's own settings are set at install time and it starts without a visit to `/plugin` → Configure.

For a plugin already installed, this shows its options and which are still unset:

```bash
claude plugin configure <plugin>
```

Adding `--values-stdin` makes the same command read new values from stdin and save them, which lets her script supply them without prompts.